**Q: I came across something called D&B Hoovers in the Claude marketplace. What is it, in plain terms?**

D&B Hoovers is a connector listed in the Claude marketplace, where it has an "Add to Claude" button. It brings D&B's commercial intelligence, meaning data on companies, their contacts and related signals, directly into Claude. The intended users are sales and revenue teams. According to the listing, it helps those teams do three things with buying signals: identify them, prioritize them and act on them. The listing's one-line summary reads, "Access trusted D&B intelligence, contacts, and signals to uncover opportunities and take the next best action."